A travel agency's itinerary builder reports "done" too early. Whenever the agent pauses for permission, the PHP worker stops listening and the customer gets half a trip plan. The worker exits as soon as the session goes idle.

Idle has more than one meaning in Claude Managed Agents. A `session.status_idle` event carries a stop reason, and the type `requires_action` means the session is waiting on the client, for example for a decision on a paused tool call. The loop must keep streaming in that case. In the PHP SDK, the value is at `$event->stopReason->type`:

```php
foreach ($stream as $event) {
    // handle messages and answer paused tool calls here
    if ($event->type === 'session.status_idle' && $event->stopReason->type !== 'requires_action') {
        break;
    }
    if ($event->type === 'session.status_terminated') {
        break;
    }
}
$stream->close();
```

With `$stream` opened by the beta method `$client->beta->sessions->events->streamStream()`, the worker now leaves on idle only when the stop reason is something other than `requires_action`.